**A simple way to remember Claude's OpenTelemetry platform support**

*I keep losing track of which cloud traces what. Seven platforms is a lot to hold in my head when teammates ask me. Is there a pattern?*

Think of it as two groups. The first has three members: the Claude API, Claude Platform on AWS, and Claude Models on Google Cloud (Anthropic managed). OpenTelemetry tracing there covers both the Messages API and Managed Agents. The second has four members: Amazon Bedrock, Amazon Bedrock (bedrock-runtime), Claude Models on Google Cloud (Google managed), and Microsoft Foundry. For those, the Messages API is the only API listed. The cloud vendor doesn't determine the group, since AWS and Google Cloud each have offerings on both sides. Every listed API is available on all models.